**Can I use a pause as a hold on old sessions? I deleted one by mistake yesterday and paused its agent this morning to keep the files around.**

A pause gives you no such hold. On a self-hosted Claude Managed Agents server, sessions that are terminated, archived, or deleted can lose their `/workspace` volumes at any time, whether or not the agent is paused.

If the volume still exists, copy it now. Its name is `<project>-ws-<session-id>` on Docker Compose and `workspace-<sandbox-name>` on Kubernetes. Mount it read-only, copy with a tool that doesn't follow symbolic links, such as `tar`, and check that the copy printed no error and that `tar -tf` lists what you expect.